**Q: I'm new to this and want to build a marketing tool that makes and posts social media videos automatically. How would I lay out the steps with Claude?**

Use a chaining workflow, where a big task is split into smaller steps that run in order. For this tool, the chain could look like this:

1. Find related trending topics on Twitter.
2. Select the most interesting topic (using Claude).
3. Research the topic (using Claude).
4. Write a script for a short format video (using Claude).
5. Use an AI avatar and text-to-speech to create a video.
6. Post the video to social media.

Claude handles steps 2, 3 and 4, each as its own focused task instead of one massive prompt.